**Q: I'm about to wire my shopping agent's output into a web UI. Does the commerce-builder plugin have anything for that part?**

Yes, the commerce-ui-tools skill. It ships in the commerce-builder Claude Code plugin from the GitHub repository anthropics/commerce-agents, and it loads when you are building or reviewing how a commerce agent's output reaches a frontend. It describes the reference contract for presentation tools, the tools through which the agent shows UI components. The topics are server-side enrichment, suggestion chips, the event stream, progressive rendering, the built-in components of the shopping and merchant roles, and how to add a vertical component. To install the plugin:

```bash
claude plugin marketplace add anthropics/commerce-agents     # or the path of a local clone
claude plugin install commerce-builder@claude-commerce-agents
```